**Q: I'm writing my first hooks for a Claude Code plugin. Does Anthropic provide anything to check them before I ship?**

Yes. The plugin-dev toolkit, a plugin in the anthropics/claude-plugins-official GitHub repository, has a skill called hook-development, and that skill includes three utility scripts for validating, testing and linting hook implementations before deployment. They live in `plugins/plugin-dev/skills/hook-development/scripts/`:

- `validate-hook-schema.sh` validates a `hooks.json` configuration file for correct structure and common issues.
- `test-hook.sh` runs an individual hook script against sample input.
- `hook-linter.sh` checks hook scripts for common issues and best-practice violations.

One script covers the configuration file, and the other two cover the hook scripts themselves.